**My support bot should switch to a different system prompt once it learns which product the customer has. Can I just `update` the running thread helper?**

Not once the thread has a response. From then on, the SDK helper for Claude's message threads (a beta Messages API feature) refuses any turn that changes `system` or `tools`, which belong only on the create request that starts a thread.

You have two routes. Start a new thread from the helper's `params` with the new prompt, or `fork` the thread and `update` the fork before its first turn. Each sends the whole conversation in a new create request. On some models, including Claude Opus 5.6 and Claude Sonnet 5.6, the change invalidates earlier `thinking` and `redacted_thinking` blocks and can return a 400. There, start from `params` with those blocks removed from `messages`, since a fork keeps them.